**Anthropic-managed git and PR Steward's pushes**

Anthropic-managed git affects which credentials PR Steward uses when it runs in a self-hosted environment. PR Steward pushes commits to pull requests to address review feedback, and it attempts to fix failing checks and resolve merge conflicts. On a self-hosted runner that lacks Anthropic-managed git, those pushes are made with the runner's own git credentials. When you set up GitHub branch rules for PR Steward in a self-hosted environment, keep the runner's git identity off the ruleset's bypass list.